**Q: Ran the Claude Cookbook multi-document agents notebook and got a wall of "Thought / Action / Observation" text. What am I looking at?**

That is the reasoning loop of a LlamaIndex `ReActAgent`. The notebook (Python, published March 2, 2024) builds one per city on Claude Opus 5.5:

```python
agent = ReActAgent.from_tools(
    query_engine_tools,
    llm=llm,
    verbose=True,
)
```

The printed steps come in this order. Thought is the agent's reasoning about what to do. Action is the tool name, either `vector_tool` or `summary_tool`. Action Input is what the agent passes to the tool, and Observation is the tool's result. Once the agent decides that no more tools are needed, it prints a final Thought and then the Answer. The Boston query began like this:

```
Thought: I need to use a tool to help me answer the question.
Action: summary_tool
Action Input: {'input': 'Summarize the sports teams in Boston'}
```